The unified HIPAA configuration, an organization setting on Claude Enterprise plans, can be applied only by the organization's Primary Owner. Owners can help prepare for it, but they cannot apply it. Once applied, it affects the whole organization and cannot be undone. Some settings turn off in the process, and the earlier settings are not restored automatically. If Apply is grayed out and shows a message to contact Anthropic Support, the organization cannot apply the configuration on its own.